**I'm new to this and not sure what I'd even type. What sorts of things can I ask Claude to do with PandaDoc connected?**

The PandaDoc listing in the Claude Marketplace offers four sample requests. You can ask Claude to prepare an NDA, meaning a non-disclosure agreement, from your existing templates. You can have it send a proposal to a client. You can ask which contracts are still waiting to be signed. And you can ask it to pull the complete audit trail for any document. The first two requests cover preparing and sending paperwork, while the last two cover checking on documents that already exist. The listing says to connect your PandaDoc account to manage this work from the conversation.